**Research Only Mode and Full Protocol Mode compared**

The clinical-trial-protocol-skill in the anthropics/life-sciences GitHub repository begins by telling Claude to show a welcome message and wait for the user to pick a mode. Option 1 is Research Only, option 2 is Full Protocol, and option 3 exits. The two working modes differ in scope, deliverable and ending. Both rely on waypoint files, which are the files in the `waypoints/` directory where the skill keeps its data.

| | Research Only Mode | Full Protocol Mode |
|---|---|---|
| Menu option | 1 | 2 |
| Steps run | Steps 0-1 only | Steps 0-5, sequentially |
| Deliverable | A formatted markdown research summary | A clinical trial protocol |
| Closing output | Location of the summary and an offer to continue with the full protocol | Congratulations, location of the protocol and next steps |

In Research Only Mode, the summary is produced once Step 1 completes. Claude is directed to read the waypoint files, write a comprehensive markdown summary, save it to `waypoints/research_summary.md` and display a completion message with the key findings. The user can then continue to the full protocol or exit.

Full Protocol Mode starts with a check for existing waypoints. If they exist, the workflow resumes from the last completed step, and if there are none, it starts from Step 0. From that point the steps execute in sequence.

The skill's instructions for final output also tell Claude to remind the user of its disclaimers.